After a reorganization, a product lawyer has a new marketing contact, wants upcoming launches checked on a different schedule, and has lost access to the team's chat tool. Three small updates, and she is unsure where each belongs.

The `/product-legal:customize` skill in the claude-for-legal product-legal plugin lists the groups that hold them. People covers product partners by surface, the escalation chain (manager, GC, risk committee) and the marketing counterpart, so the new contact goes there. Workflow covers matter workspaces, launch-radar watcher cadence and the launch review template, so the schedule goes there. Integrations covers the status of Jira, Linear, Asana, Slack and document storage, plus fallbacks, which is where the lost Slack connection is recorded.

She makes them one after another, since the skill takes one change at a time.